**Comparison: `withLock` and the `TokenBroker` refresh lock**

A distributed lock lets only one process across a fleet run a piece of work at a time. The Zoom plugin's distributed meeting fallback reference (anthropics/knowledge-work-plugins) recommends one for shared singleton jobs, and names token refresh rotation and the reconciliation scheduler leader as examples. It shows two ways of using such a lock, and they differ most in what the losing process does.

The general Redis-style skeleton is short:

```ts
export async function withLock(lock: { acquire: (k: string, ttlMs: number) => Promise<boolean>; release: (k: string) => Promise<void> }, key: string, fn: () => Promise<void>) {
  const got = await lock.acquire(key, 10_000);
  if (!got) return;
  try {
    await fn();
  } finally {
    await lock.release(key);
  }
}
```

`TokenBroker.getToken()`, which supplies Zoom access tokens to callers, handles its lock inline.

| | `withLock(lock, key, fn)` | `TokenBroker.getToken()` |
|---|---|---|
| Key | Passed in by the caller | `zoom:s2s-token:refresh` |
| Lock TTL | 10,000 ms | 10,000 ms |
| When it tries for the lock | On every call | Only when the token cached under `zoom:s2s-token` is missing or has 60 seconds or less left |
| Work done while holding it | Runs `fn` | Fetches a fresh token |
| Lock not obtained | Returns without running `fn` | Sleeps 200 ms and re-reads the cache |
| Release | In `finally` | In `finally` |

A caller of `withLock` that loses the race receives no error, and its work is skipped. The broker has to return a token, so after its 200 ms pause it accepts the cached one only when more than 30 seconds remain, and otherwise throws `token_refresh_lock_contention`. When the first read finds more than 60 seconds remaining, the broker returns that token and never touches the lock.